Ravi's assistant for factory maintenance crews looks up passages from equipment manuals and hands them to Claude with each question. His search finds plenty of relevant pages, and he wonders what limits how much of that material the model can actually draw on.

His setup is retrieval augmented generation (RAG), which lets Claude use internal knowledge bases to answer domain-specific questions. The limit he is asking about is the model's context window. According to the evaluation recorded in the Claude Cookbook's RAG guide (July 2, 2024), context window size determines how much retrieved information a model can use. A larger window enables better use of retrieved content, and that affects the quality of generated responses.

When Ravi decides how many manual passages to send, or compares models, he should weigh the window size against the volume of text he retrieves.